**How do I get a streamed response out of the Claude Java SDK?**

Call `client.messages().createStreaming(params)`. It takes a `MessageCreateParams` object describing the request and returns a `StreamResponse<RawMessageStreamEvent>`, a handle to the events that the Claude API sends while the reply is being generated. Open it in a try-with-resources block, then read the events through `streamResponse.stream()`:

```java
MessageAccumulator accumulator = MessageAccumulator.create();
try (StreamResponse<RawMessageStreamEvent> streamResponse = client.messages().createStreaming(params)) {
    streamResponse.stream().forEach(accumulator::accumulate);
}
Message message = accumulator.message();
```

Here each `RawMessageStreamEvent` goes to a `MessageAccumulator`, the SDK helper that assembles the events into a final `Message`. You can instead chain further operations on `streamResponse.stream()`, for example to pick out text and print it as it arrives.